When `client.Beta.UserProfiles` is the only user profile entry point a Go client offers, that client predates version 2.3.0 and is too old for Claude Models on Google Cloud (Anthropic managed). Other languages show their age differently there. A `NotImplementedError` identifies a Ruby SDK older than 2.3.0. Requests landing on the workspace URL identify an old PHP (below 1.3.0), C# (below 1.0.1), Java (below 3.3.0), TypeScript (below 1.1.1) or Python (below 2.3.0) client. Upgrading to the newest release is the remedy, and calling the organization-level base URL is the alternative.